**Q: My agent gathers a few notes between model calls. Can the Claude thread helper hold them unsent, and can I view the entire history?**

Yes on both counts, using the SDK helper for message threads (a beta Messages API feature, header `message-threads-2026-08-12`).

To add messages with no request going out, call `thread.append(...)`. C# and Go write it `thread.Append(...)`, and PHP writes `$thread->append(...)`.

To see the full conversation, even though continue requests upload only the new messages, read:

- Python, TypeScript, Ruby: `thread.messages`
- C#: `thread.Messages`
- Go: `thread.Messages()`
- Java: `thread.messages()`
- PHP: `$thread->messages()`

Appended messages also survive a refusal: they stay staged, whereas the helper takes back the messages passed to the refused call.